# Briefing: Claude Code Inside Bubble's Engineering Team

**The company.** Bubble is a no-code AI app development platform. Its Claude customer case study lists it as a software startup in North America and counts more than six million users, who have built more than seven million web and native mobile apps. Bubble uses Claude in its product, and its engineers also use Claude Code internally. This briefing covers the internal use.

**Adoption.** The case study reports that the majority of Bubble's engineers use Claude Code and that every new hire is onboarded to it on day one.

**Effect on priorities.** Claude Code changed how the team thinks about what is worth building. Engineering Manager Zoe Lapomme put it this way: "It's less about things we couldn't do and more about things that weren't worth attempting before. The effort-to-reward ratio has shifted significantly."

**An example from the backlog.** The Notes panel and the style variables subtab in the Bubble editor had been waiting on the backlog because the migration work they required was not justified. The team used Claude Code to move the frontend from jQuery to SolidJS and to implement new designs. That lowered the bar far enough for the work to ship.

**Effect on onboarding.** Getting new engineers and contractors up to speed on an unfamiliar codebase became meaningfully faster, the case study says. Zachary Tessler, AI Engineering Lead at Bubble, commented: "Everyone's had Claude Code from the start, but it's hard to imagine doing it the old way now."